A QA engineer is setting up an agent to click through a desktop accounting application on a large, high-density monitor. Before writing the capture code, she has to decide what size of screen image to send to Claude Opus 4.8.

Her project relies on computer use, the Claude Platform capability for operating a computer's interface. On Claude Opus 4.8 it works across a range of resolutions, with an upper limit of 2576px / 3.75MP. If her monitor's native capture exceeds that maximum, she should scale it down.

The ceiling need not be her target. In Anthropic's internal computer use testing, images sent at 1080p gave a good balance between performance and cost, which makes 1080p a sensible first setting for her test agent.